Knowing when legal gets involved is central to reviewing hires and terminations. Some teams see every offer, others only exec offers or those carrying restrictive covenants, and some never do. Terminations vary the same way: all of them, performance-based ones only, or only reductions in force (RIFs). Severance may follow a formula, be discretionary or not exist, and a release may be required always or only above some severance amount. The employment-legal plugin in Anthropic's claude-for-legal repository asks about each of these, plus standard offer-letter contents, during its cold-start interview if no templates were shared.